While reviewing usage logs for a research assistant that runs web searches through the Claude API, a developer spots nonzero values under `ephemeral_5m_input_tokens` and cannot match them to anything the code requested. That field counts tokens written to the 5-minute prompt cache. Web search is a server tool, and Claude's prompt caching stores server tool results automatically, which accounts for the writes the developer never asked for.